A new hire at an engineering firm has a working company login but cannot use it to sign in to Claude. The firm's primary owner tries the same login system and gets in at once, so the support analyst assumes that the new hire mistyped something.

The owner's success may prove little. The Compliance API call GET `/v1/compliance/organizations/{organization_id}/settings` returns `identity_providers`, the parent organization's identity provider (IdP) connections. In each entry, `sso_restricted_to_scim_directory_members` says whether sign-in with that connection is limited to the people its SCIM directory lists as active. Primary owners and parent organization owners are exempt from that limit.

If the field is true, the analyst should check whether the connection's SCIM directory lists the new hire as active, and should not use an owner account as the test. The setting is returned only to API keys that are not restricted to a single organization.